# Timeline of a tool-call test on a Claude Enterprise MCP tunnel

A tool-call test has a clock on it, so it helps to see the order of events. In this example an operator, Ines, works with Karim, a member of her organization. The MCP server already has a connector, which the test requires. (A research preview tunnel needs release 3.0.0 or later for this test.)

**10:00.** Karim opens his connector settings in claude.ai, finds the connector, and clicks **Connect** to sign in.

**10:03.** He asks Claude to use one of the connector's tools and tells Ines the time.

**10:04.** Ines reads the log of the proxy, `mcp-proxy`, from the deployment directory of her Docker Compose install:

```bash
docker compose logs --since 2m mcp-proxy | grep "request completed"
```

The command covers the last 2 minutes only, so it has to run within 2 minutes of Karim's call. On Helm, the `kubectl logs` command spells the same window `--since=2m`.

**10:05.** Ines picks out the line whose `request_host` is the connector's hostname and reads `status`, the MCP server's response. A `200` or `202` at the time of the call proves that the tunnel works. A `401` from before sign-in is normal. No line for the call, or some other status, would mean finding where the request failed, and that search widens to 15 minutes of both `tunnel-client` and `mcp-proxy` (`--since 15m` here, `--since=15m` with `kubectl`).

Ines had already seen `relay authenticated` in the `tunnel-client` log, using the connection check, which has no time filter. She still ran the test, because that line says only that Anthropic accepted the connect token. It doesn't establish a current connection or a correct domain and certificate.